**A Ruby app that already calls Claude and now wants spans**

Take a Ruby application whose `Gemfile` contains `anthropic` but which has never used the OpenTelemetry SDK. To prepare it for OpenTelemetry tracing, the Anthropic Ruby SDK gem is updated and `opentelemetry-sdk` is added, giving it a console exporter that prints spans:

```bash
bundle update anthropic
bundle add opentelemetry-sdk
```

Had the OpenTelemetry SDK been in use already, the second command would be unnecessary. Had the `Gemfile` lacked the gem, the first command would be `bundle add anthropic`.